**I've seen the phrase "Anthropic-operated tunnel edge" for Claude Platform MCP tunnels, yet the IP ranges are described as Cloudflare's. Which is it?**

Both descriptions point at the same thing, because responsibility is divided. The tunnel edge consists of Cloudflare edge servers, reached at `198.41.192.0/19` and `2606:4700:a0::/44` on port 7844 (TCP and UDP), and Cloudflare operates the underlying network. The tunnel that runs over those servers is provisioned and controlled by Anthropic. "The Anthropic-operated tunnel edge" and plain "the edge" are aliases for it. From your side, the edge is what cloudflared, the connector running in your network, dials out to. MCP tunnels on Claude Platform are a research preview available by requesting access.